# Who controls seat tiers and API availability in Claude for Government

The **Config** page of the Claude for Government admin portal serves two roles: tenant administrators and organization owners. Most settings can be set at both the tenant and the organization level. Two settings in the Admin Console category are reserved for tenant administrators, and organization owners see them as read-only.

The first is **Let organizations manage their own seat tiers**, which is on by default. Seat tiers come in two kinds, Anthropic-managed and self-managed. With the setting on, organization owners can create and edit self-managed tiers on the Tiers page in addition to the Anthropic-managed ones. Switching it off has a second effect on a different page: the **Reset usage limits** action on the Users page becomes unavailable as well.

The second reserved setting is **Compliance API**, also on by default. It determines whether the Compliance API is available. While it is off, requests to the API are refused, but keys that already exist remain in the list so that they can be revoked.

**Analytics API** makes a useful comparison. It treats keys the same way: when it is off, requests from the organization's keys are refused and the existing keys stay listed for revocation. It differs in that it starts off, it decides whether the Analytics API is available to an organization's keys, and it is not one of the two settings that only tenant administrators can change. Saving **Analytics API** as off for an organization can also exclude that organization from tenant usage keys, the keys that tenant administrators create to read usage and estimated cost across organizations.